**Units and provenance in the Claude for Manufacturing handoff contracts**

Claude for Manufacturing is a plugin in the GitHub repository anthropics/claude-plugins-official. Its skills pass structured data to one another, and each handoff is defined by a contract: a file describing the shape that one skill (the producer) emits and another (the consumer) reads. Two of the rules shared by all these contracts govern what must accompany a value when it crosses from one skill to the next.

The first concerns quantities. A count travels with its unit of measure, and an amount of money travels with its currency code. The contracts README gives the reason in one line: "A total computed across two units is not a total." Wherever the unit could vary, a bare number is therefore not allowed in a contract.

The second concerns derived fields, meaning anything the producer worked out rather than read. Each such field carries its provenance, a record of where it came from: which file, which page, which record, which prior job. The same requirement arises independently for fields extracted from an RFQ, for quote cost lines, for cited work orders, for recurrence findings and for trade study scores. Because it recurs in so many places, the plugin states it once as a contract rule and does not leave it as separate rules in the individual skills.

Provenance serves the consumer directly. A consuming skill has to say in its own output which of its inputs were read and which were inferred, so it is entitled to receive that distinction from the producer.